**Incident review: a research agent that found nothing**

*Summary.* A literature-review agent built on Claude Managed Agents produced empty reports after it was moved to a new cloud environment. Both `web_search` and `web_fetch` from `agent_toolset_20260401` were enabled, and both listed `arxiv.org` in `allowed_domains`.

*The mistaken assumption.* The engineer knew that the two web tools run on Anthropic's servers whatever the environment type, rather than in the session's container. From that they concluded that the environment's networking setting could not affect them.

*Cause.* The new environment used `limited` networking, and its `allowed_hosts` list named no hosts. Under `limited` networking that list governs the web tools too. `web_fetch` answers with an error result when a URL's host is not matched by `allowed_hosts`, and `web_search` drops results from unmatched hosts. With no hosts listed, neither tool returns a page or a search result.

*Why the first diagnosis missed it.* The team initially suspected the tools' own domain lists, which show similar symptoms. A fetch outside a tool's list appears as an `agent.tool_result` event with `is_error: true` and content naming `url_not_allowed`, while search leaves out-of-list results out without any signal. Checking the agent showed that the paper site was on both tools' lists, which pointed the team to the environment.

*Fix.* The team added the paper site's host to `allowed_hosts`, and results returned.

*Side effect recorded.* An `allowed_hosts` entry is not scoped to the web tools. A host added there so that search or fetch can reach it becomes reachable from the sandbox as well, so the agent's bash commands gained access to the same host. The team accepted that for this one site and now reviews each new entry with both paths in mind.